**Plugin and marketplace configuration in added directories**

A directory brought into Claude Code with the `--add-dir` flag can carry configuration about plugins and plugin marketplaces. Support for reading that configuration from such directories was added on February 17, 2026, in version 2.1.45. The release named exactly two keys that Claude Code would read there: `enabledPlugins` and `extraKnownMarketplaces`.